A recipe app's nightly sync dropped the office network from the addresses permitted to use Claude, and the staff are now blocked. The developer on call wants to know which repair routes remain.

There are two, plus a fallback. An admin or owner can correct the IP allowlist on its settings page in the Claude Console or claude.ai, if that page is reachable from where they are. The second route is the Admin API for the IP allowlist, which is in beta (header `admin-ip-allowlist-2026-10-22`). Any credential able to replace the list can repair it, as long as the request comes from an address that is still listed. The server that made the bad write is a candidate, because while the allowlist is on the API checks that a new list keeps the sender's address.

When both routes fail, the developer contacts Anthropic support at https://support.claude.com.